**Decision guide: does House Blueprints for Minecraft fit the task?**

House Blueprints for Minecraft, listed among the plugins in the Claude marketplace on claude.com, gives a user a build plan after the user tells Claude what to build, such as a castle, a cottage or a lighthouse. Three checks show whether it matches a given need.

**1. Check the kind of help needed.** The plugin's house-blueprints component is intended for a person who wants to build something in Minecraft, a starter house for instance, and who needs any of the following for it:

- an idea
- a design
- a blueprint
- a layer-by-layer plan
- a block or material list
- a schematic

A need that appears on this list falls within the component's described use.

**2. Check what comes with the plugin.** The house-blueprints component is one of two that the listing shows as included. The other is Pagespool for Litemapy, and the listing says that it connects to api.pagespool.com. Anyone reviewing what the plugin connects to will find that address named there.

**3. Check whether an official product is wanted.** This plugin is not one. Its listing states that it is "NOT AN OFFICIAL MINECRAFT PRODUCT" and that it is "NOT APPROVED BY OR ASSOCIATED WITH MOJANG OR MICROSOFT."